The Benchling integration in Claude is not limited to a customer's internal Benchling data. Users can choose to pull in public literature sources as well, which combines internal and external knowledge in one place. One example is asking Claude to compare IC50 results from Benchling experiments with recent PubMed articles on AAV stability.